Someone redistributing imageio 2.37.0 or imageio-ffmpeg 0.6.0, modified or not, has to carry along three things: the copyright notice, the list of conditions and the disclaimer. A source code redistribution keeps them in place. A binary redistribution reproduces them in the documentation and/or other materials that accompany it. These two conditions, under which use and redistribution are permitted, come from the BSD 2-Clause License, whose text is printed in `THIRD_PARTY_NOTICES.md` of anthropics/skills.